**Does the pitch-deck skill handle a half-finished deck differently from an empty template?**

Yes. The pitch-deck skill in Anthropic's anthropics/financial-services repository includes a decision tree that separates three kinds of task. An empty template that needs source data goes through the skill's Template Population Workflow. Slides that are already populated and need edits are handled by extracting the current content, modifying it and validating again. Existing slides whose only trouble is formatting get targeted fixes drawn from the skill's "Common Failures" table. A deck with content already in it therefore takes the second or third route, depending on whether the content or the formatting needs to change.